Section 2 of the Claude for Financial Advisors Contributor License Agreement (CLA), v2.2, is titled Grant of Copyright License. Subject to the agreement's terms, the Contributor grants Anthropic and recipients of software distributed by Anthropic a perpetual, worldwide, non-exclusive, no-charge, royalty-free, irrevocable copyright license. It allows them to reproduce, prepare derivative works of, publicly display, publicly perform, sublicense, and distribute the Contributions and such derivative works.